**Dispatching on (`toolset_name`, `name`)**

The pair (`toolset_name`, `name`) is the key to use when routing `tool_use` blocks from the Claude API's browser use tool (`browser_toolset_20260801`). The first value is `"browser"` for browser calls, and the second is the member tool, the individual action such as `navigate` or `screenshot`. Your executor, the code that drives the browser, should check both values. Relying on `name` alone is unsafe because a custom tool in the same request may have the same name as a member.